A consultant who analyzes energy bills for small factories has finished a run of his automated analyst. Before downloading anything, he wants the names and sizes of the files belonging to that one job.

With Claude Managed Agents, he lists them through the Files API, passing the ID of the session (the running agent instance) as `scope_id`. The Files API is a separate feature in beta, so using `scope_id` requires also passing the Managed Agents beta header, `managed-agents-2026-04-01`. In the Anthropic Python SDK the header goes in `betas`:

```python
outputs = client.beta.files.list(
    scope_id=session.id,
    betas=["managed-agents-2026-04-01"],
)
for f in outputs.data:
    print(f.filename, f.size_bytes)
```

The list shows what the agent wrote to `/mnt/session/outputs/`, and it also includes the input CSV mounted to the session. He picks the report by `filename` and fetches it with `client.beta.files.download(report.id)`.